Felix trains new hires at a software company's support desk and is writing a cheat sheet. He wants the precise names of the operations Claude uses when it digs through customer chats or answers a support case, plus any leftovers that fit neither group.

The Chatbase MCP server, which connects Claude to a Chatbase workspace, includes these conversation and ticket tools:

```
chatbase_search_conversations
chatbase_export_conversations
chatbase_update_conversation
chatbase_list_tickets
chatbase_create_ticket_message
chatbase_update_ticket
```

Three more names appear in its tool list as well:

```
chatbase_chat
chatbase_open_app
chatbase_whoami
```

The first group supports what Chatbase describes for Claude: searching and exporting conversations and call transcripts, and working help desk tickets, including replies to customers and internal notes. Felix adds one caution to his sheet: export is off by default, and the user chooses permissions per resource.